A data engineer named Priyanka sends an instruction to an agent whose sandbox draws on S3. The request succeeds, but the sandbox never comes up, and she is about to add retry logic that posts the instruction a second time.

She should leave the resend out. In a Claude Managed Agents session on Amazon Bedrock that has an `s3_mount` or `s3_object` resource, the Send Events request (`POST /anthropic/v1/sessions/{session_id}/events`) does not wait for the sandbox. If the sandbox does not start, the request still succeeds. Messages the session accepted are kept in that case, so they should not be sent again.

A successful response in such a session therefore does not show that the sandbox is running. Priyanka can watch for `session.error` events, which report a failed mount or copy, or a `working_directory` that cannot be created, and can report other causes.